When a Flutter app's attempt to join a Zoom Video SDK session fails right away, two things are worth checking: whether the session token is invalid or expired, and whether the session fields are mismatched. That diagnosis is the first branch of the fast decision tree in the 5-minute preflight runbook for Video SDK Flutter, which the partner-built Zoom plugin for Claude includes in the anthropics/knowledge-work-plugins repository.